Token spending in a Claude API agent can be dialed back at the price of some thoroughness, or raised to gain more of it. A team running routine tasks may want a middle position, while a team whose priority is correctness over cost may accept the larger bill. Both choices are made through one setting, the effort parameter, on models that support it. The middle position is `medium`, frequently a good compromise, and the correctness-first choice is `max`. The request carries the value as `output_config: {effort: ...}`.